Whether a plugin's pre-approved tools can still trigger permission prompts depends on where the plugin came from. Starting with Claude Code v2.1.284, four origins escape the managed-only restriction, each subject to further conditions: session-only plugins, Anthropic sources, the organization's claude.ai marketplaces, and marketplaces named in managed settings. For a plugin from anywhere else, the tools listed in the `allowed-tools` frontmatter of its skills and commands fall under the `allowManagedPermissionRulesOnly` setting when an administrator has turned it on.